Getting a single question answered, having one idea tried, receiving a list of options, being pointed to the right page and leaving a search to run unattended are all intended ways to do Claude API latency work. The user sets the scope, depth, check-in rhythm, answer format and stopping point. What stays constant across these styles is a set of six rules that guard the trustworthiness of the outcome, the ground rules of `/claude-api latency-optimize` in the claude-api skill.